`BetaManagedAgentsSessionAgentUpdate` is a mid-session agent configuration update in the Claude Managed Agents beta Sessions API. Only `tools` and `mcp_servers` are updatable through it. The update is a full replacement: whatever array is provided becomes the new value. To preserve existing entries, a client should GET the session, modify the array and POST it back.

```
GET  /v1/sessions/{session_id}
POST /v1/sessions/{session_id}
```